**What has to be true before a connector's skill loads in a chat**

A member signed in on a Team or Enterprise plan gets no skills from a connector until the organization has turned skills on. Pro, Max, and Ultra are the other eligible plans, and the web, desktop and mobile Claude apps all qualify. Even on an eligible plan, some connectors have skills switched off by Anthropic, and the user may be asked before Claude loads a skill. These rules govern Skills over MCP, the feature through which MCP connectors serve skills to Claude chats.